Delete User Profile is the endpoint in the Claude platform's User Profiles API that removes a user profile, meaning the record of an end customer that a platform registered. The profile to remove is identified by its ID in the path:

```
DELETE /v1/user_profiles/{user_profile_id}
```

One example of an occasion to call it is when the end customer closes their account.